**Q: I was testing a Claude Code self-hosted runner on a Mac, the machine dozed off over lunch, and after it woke up the runner died with a fatal line. What happened?**

Most likely the runner lost contact with Anthropic. A runner, the process that executes cloud sessions on your host, can exit the next time it reaches Anthropic after being out of touch for a while, and a sleeping host is one way that happens. Check the log for a `[runner:fatal]` line containing either `runner record gone server-side` or `poll auth failed`. Start the runner again to recover. Note that `poll auth failed` is also logged when the environment secret was revoked; in that case the runner needs the new secret. Self-hosted environments are in public beta for Team and Enterprise plans.